The `/oauth/authorize` path on `auth.claude.com` is the authorization endpoint of Sign in with Claude, which Claude Platform offers in beta. Its full address is `https://auth.claude.com/oauth/authorize`. Two things happen on that page: the user signs in to Claude, and the user approves your app. Your back end is responsible for getting the browser there. When the user clicks your Claude sign-in button, the back end replies to the click with a 302 redirect to the endpoint.